**`ClaudeSDKClient.interrupt()`**

`interrupt()` is an async method of `ClaudeSDKClient`, the Python Agent SDK class that keeps a conversation session open across exchanges. It sends an interrupt signal, takes no arguments, and returns `None`. The method only works in streaming mode. The SDK's standalone `query()` function does not support interrupts, so they require the client class.

```python
async def interrupt(self) -> None
```